# Design note: retry policy for a Rust service on the Claude API

This service uses the Anthropic Rust SDK (beta). The note records what the SDK does by default and where we change it.

**Default behavior.** Certain failures are retried up to two times, so a request gets three attempts at most. The eligible failures are:

- connection errors and timeouts
- 408 Request Timeout
- 409 Conflict
- 429 Too Many Requests
- 5xx server errors

**Response headers.** The status code isn't always the deciding factor. When `x-should-retry` is present, with a value of `true` or `false`, the SDK follows the header in place of the status. For timing, it waits the period given by `retry-after`, or it applies a short exponential backoff.

**Methods that create resources.** Repeating a create request could leave two copies of a resource. For that reason the SDK is stricter with some create methods, `client.messages().batches().create()` among them. Those are retried in only two situations: after a 429, or when the SDK can't connect. Our batch submission code therefore can't count on an automatic retry after a 5xx.

**Our configuration.** The `max_retries()` method exists on both the client builder and individual requests. We disable retries on the client, because our interactive endpoints should report failures quickly, and we raise the count for the nightly report call:

```rust
// All requests from this client:
let client = ClientBuilder::from_env().max_retries(0).build()?;
// This request only:
let message = client.messages().create(params).max_retries(5).await?;
```